A transcript-analysis service packs long meeting recordings' text into Claude Sonnet 5.6 requests, filling nearly all the available room. The developer's homemade counter adds up only what the service sends. She has learned that the API inserts some text of its own and wants to know what it costs in money and in space.

That text is the writing-speed note: a short addition to the system prompt telling Claude Sonnet 5.6 its approximate writing speed. It is present on requests with or without a system prompt, and no request parameter disables it.

On cost, the note's text isn't billed. On space, it does count toward the context window, and toward a task budget if the request uses one. Her cost forecast needs no change, but the packing logic should leave a little room for the note.